**Adjusting the `model` value when moving a Claude Messages API request between platforms**

A request body copied from one cloud platform to another may need a different model ID. Sample Claude Messages API calls for Google Cloud (Anthropic managed) and for Claude Platform on AWS name the model plainly as `claude-opus-5-5`. The sample call for Amazon Bedrock names the same model with a leading `anthropic.`:

| Platform | `model` value |
|---|---|
| Claude Platform on AWS | `claude-opus-5-5` |
| Google Cloud (Anthropic managed) | `claude-opus-5-5` |
| Amazon Bedrock | `anthropic.claude-opus-5-5` |

Among these three, the prefixed ID `anthropic.claude-opus-5-5` goes with Amazon Bedrock.